A product revenue table with only 3-5 top-level categories falls short of what Anthropic's initiating-coverage skill asks for, because granular sub-categories are mandatory. Three measures are needed per category: revenue in $M, share of total revenue, and year-over-year growth. The change in revenue mix over time has to be visible, and every projection has to be linked to the Assumptions tab. Together these form the key requirements of Revenue by Product/Category, in the skill's Task 2 financial modeling workflow in the equity-research plugin of `anthropics/financial-services`.